# Grok Build: Plan, Scale, Ship

Grok Build is an AI coding platform listed on Claude Marketplace with the label "Powered by Claude". It is designed for teams and agents to build software together, and its listing sums up the workflow in three stages: plan in shared projects, scale with cloud agents, and ship securely to production. Each stage corresponds to a feature that the listing describes.

**Planning.** The first stage takes place in a feature called Projects, which is a multi-agent, multi-teammate workspace. Engineers, product managers (PMs) and designers share one space and one context there, and they build with agents side by side.

**Scaling.** The second stage belongs to cloud agents. According to the listing, these agents scale to the size of the work, and they plan and clear a team's backlog in parallel. They have virtual machines (VMs) for three operating systems: Mac, Windows and Linux. On that basis, the listing says that cloud agents can work on any app or take on any migration, and it presents them under the heading "Ship large projects in less time with cloud agents".

**Shipping.** Review agents handle the last stage. The listing states that they check every change for vulnerabilities and suggest fixes, and that this happens before anything reaches production. The heading for this feature is "Deploy secure code, every time".

Two named kinds of agent therefore appear in the description of Grok Build. Cloud agents work through the backlog, while review agents examine changes for security flaws ahead of release. The people on the team work alongside agents in Projects.